**Retries and double submissions on a Safety Case**

*Two questions from someone wiring up retry logic. Is it safe to resend a Safety Case response after a timeout? And what if a teammate already responded by file?*

Resending is safe as long as the response is the same one. The beta Safety Cases API returns 200 and nothing changes.

As for the teammate, Anthropic counts the first response, whether it comes through the API or as a file. Their file response therefore stands if it arrived first. Any other valid response to a closed Safety Case returns a 400 error with `error.details.error_code` set to `case_closed`. In your retry logic, replay exactly the response you sent the first time, and treat `case_closed` as a sign that the case won't take your different answer.